**I created a new workspace on Claude Platform. Who gets in automatically? I also can't find a way to give our finance person the Workspace Billing role.**

Two organization roles carry over by themselves. Organization admins receive Workspace Admin access to every workspace, and organization billing members receive Workspace Billing access to every workspace. Organization users and developers inherit nothing here, so each of them has to be added explicitly to each workspace they need.

You can't find the option for your finance colleague because Workspace Billing, the role for viewing workspace billing information, cannot be assigned manually. It comes only from holding the organization billing role. Once your colleague has that organization role, they get Workspace Billing access across all workspaces.